To learn how Claude handled the origins that an MCP App declared for its embedded sites, a developer reads Claude's own report in the developer console on the Claude page. Silence in the console is no proof of success, because a missing report doesn't show that an origin was allowed. The report to look for is a single line that names `frameDomains` and starts with this prefix:

```text
[mcp-ext-apps-host]
```